Olga began hand-writing message handling code so that her Kotlin inventory tool could talk to Claude for Desktop. A coworker told her there is a library for this: the Model Context Protocol (MCP) Kotlin SDK, which the Kotlin MCP server tutorial adds through Gradle.

In `build.gradle.kts`, she declares `mavenCentral()` as the repository and adds the SDK dependency:

```kotlin
val mcpVersion = "0.16.0"

repositories {
    mavenCentral()
}

dependencies {
    implementation("io.modelcontextprotocol:kotlin-sdk:$mcpVersion")
}
```

The tutorial sets the version to `0.16.0`. The latest versions can be checked at https://github.com/modelcontextprotocol/kotlin-sdk/releases. One compatibility point applies: the tutorial's server uses MCP protocol version 2025-11-25, as supported by the latest stable release of the Kotlin SDK, so clients that support only 2026-07-28 cannot connect to it.